**Worst case, old prompt instructions just get ignored by Claude Fable 5.2, right?**

Being ignored is only one of the outcomes. In Anthropic's testing, some instructions and harness interventions designed for earlier models lost their effect on Claude Fable 5.2, but others raised cost or caused side effects. A migration should therefore include a review of both prompts and harness code. Standing instructions to delegate, meaning lines that tell the model to hand work to subagents, are one item on that review. They can sit in system prompts, skills, and agent files, so read all three before migrating. If Claude Fable 5.2 delegates too much in your tests, remove the lines you no longer need.